**A `multiagent` block that allows only listed agents**

This `multiagent` block for Claude Managed Agents (beta) disables inline (unsaved) agents under both settings. The agent can delegate to one saved agent and to copies of itself, while a workflow can use version 2 of another agent. The `multiagent_20261001` type is not available on Amazon Bedrock.

```json
{
  "multiagent": {
    "type": "multiagent_20261001",
    "subagents": {
      "type": "enabled",
      "inline_agents": { "type": "disabled" },
      "predefined_agents": ["agent_01J8XkN5uT3vHpLqRfWdY2", { "type": "self" }]
    },
    "workflows": {
      "type": "enabled",
      "inline_agents": { "type": "disabled" },
      "predefined_agents": [
        { "type": "agent", "id": "agent_01Lm4cV8yQ2tNs7XbKdR5h", "version": 2 }
      ]
    }
  }
}
```